Three tickets sit in a museum's sprint board in this order: make the encryption key, hand it to Anthropic, create the workspace for the staff's collection-cataloging helper. The order is wrong.

For Enterprise Frontier Safeguards (EFS, in beta) on Claude Platform on AWS, bringing your own key is optional and means using a customer-managed key in AWS KMS. The sample key policy for that key needs the workspace's compartment ID, so the workspace ticket has to move to the top. The corrected sequence is:

1. Create the workspace.
2. Create the customer-managed key in AWS KMS, in the same region as the workspace.
3. In the Claude Console, open the Data retention page, select **Organization** at the top, and register the key with Anthropic under **Encryption keys**.

If the museum skips the key altogether, the workspace uses an Anthropic-managed key.